**Comparing expensive and cheap settings**

Mei is a staff engineer deciding on team defaults for Claude Code. Some colleagues use fast mode and high effort all day, others never touch either, and she has only anecdotes about what each choice costs.

Three attributes on Claude Code's OpenTelemetry cost counter, `claude_code.cost.usage`, answer this:

- `model` is the model identifier, for example `claude-sonnet-5`.
- `speed` is `"fast"` when the request used fast mode and is absent otherwise.
- `effort` is the effort level applied to the request: `"low"`, `"medium"`, `"high"`, `"xhigh"`, or `"max"`.

Missing values need handling in her queries. A request without fast mode has no `speed` attribute at all, so she has to filter for its absence. Likewise, `effort` is absent when Claude Code sends no effort level, for example on a model that doesn't support effort.